**I assumed `ANTHROPIC_BASE_URL` sent everything to our gateway. Why is Claude Code printing `This sign-in renews at https://platform.claude.com, even with ANTHROPIC_BASE_URL set. Allow it on your network`?**

Sign-in renewal doesn't go to the gateway address. You see this message when you signed in to Claude Code without an API key: that kind of sign-in gets renewed at `platform.claude.com`, and Claude Code currently can't reach the host from your network.

The direct remedy is to allow `platform.claude.com` on your network. When that isn't something you can arrange, set a credential that your organization's LLM gateway accepts, and Claude Code will use it to override the sign-in.